**Opus 5.6 says thinking "enabled" isn't supported. Does the model lack thinking?**

*Changed only the model ID and the Claude API sent back this 400:*

```text
"thinking.type.enabled" is not supported for this model. Use "thinking.type.adaptive" and "output_config.effort" to control thinking behavior.
```

Claude Opus 5.6 does think, and thinking is on for every request. The error objects to how you asked. Your request set a thinking budget, in the form `thinking: {"type": "enabled", "budget_tokens": N}`, which code written for Claude Opus 4.6, 4.5 or 4.1 may do.

Search your code for `budget_tokens`, change the thinking type to `"adaptive"`, and replace the budget with an effort level in `output_config`, such as `{"effort": "medium"}`. Begin at `medium` and try several levels on your own tasks.